**Q: I'm mocking up a screen in the Canopy style. Which fonts and text sizes should I match?**

Use Space Grotesk for headers and DM Sans for body text, as the Canopy build plan in Anthropic's archived riv2025-long-horizon-coding-agent-demo repository specifies. Monospace text is set in JetBrains Mono, with SF Mono as the fallback. Page titles are 24px at font-weight 600, and body text is 14px at font-weight 400. The plan gives three line heights: 1.2 for headers, 1.5 for body, and 1.7 for descriptions and other long text. Its font stacks are:

```
Headers: "Space Grotesk", system-ui, sans-serif
Body: "DM Sans", system-ui, sans-serif
Monospace: "JetBrains Mono", "SF Mono", monospace
```